The optional `max_content_tokens` field caps how much fetched text Claude's web fetch tool places in the context. Text beyond the cap is truncated, which helps control token usage on large documents.

```json
{"type": "web_fetch_20250910", "name": "web_fetch", "max_content_tokens": 100000}
```

The cap is approximate: the number of input tokens actually used can vary from it by a small amount. It applies to text content, while binary content such as PDFs is outside its reach.